Dele, an organization Owner at a podcast studio, gets a message from his AWS engineer: "Send me the values for the trust policy." He has no role yet and isn't sure where those values come from.

They come from the Claude Tag admin console. On the **Federated agent access** page, Dele goes to **Cloud roles** and clicks **Connect an AWS role**. From the card titled **Set the role's trust policy to accept these values**, he copies three rows: **Issuer**, **Audience** and **Subject prefix**.

Two more rows appear on the card. **Tenant ID for tokens** holds his organization ID. **StringLike sub** holds the Subject prefix plus `*`, which is the value that the trust policy's `StringLike` condition takes.

Dele then clicks **Cancel**. The role gets connected only after it has been created in AWS, so he returns to this dialog once the engineer is done.